`content_delta` is the delta type used by live previews in Claude Managed Agents, the feature that streams assistant text incrementally while the model generates. It differs from `content_block_delta`, the name used in Messages API streaming. The two wire formats are not the same, so an accumulator written to assemble Messages API stream text does not carry over to a Managed Agents event stream unchanged.